Squinting at a crowded week, engineering lead Samir tries to spot a half-hour gap and then re-enters the same Monday meeting by hand. The Claude iOS app can manage his calendar on any Claude plan. He asks, "When am I free this week for a 30-minute meeting?" Claude requests calendar access if it hasn't been granted, reads the calendar and identifies free slots.

Creating events works from the same conversation. For "Add a weekly team standup every Monday at 9 AM," Claude prepares the details of the recurring event and adds it to his calendar. One-off requests such as "Schedule a dentist appointment for next Friday at 10 AM" work too. Editing has a limit: the ability to edit an event depends on Samir's ownership of it, so a meeting that someone else owns may not be changeable.